**Why a working connection can ask you to sign in again**

A connection that started without trouble in Claude Code can still end later with a request to sign in. The credentials behind it are short-lived, and each renewal depends on your saved claude.ai login. Once claude.ai refuses that login, or once no login is saved anymore, nothing can be renewed, so Claude Code shuts the connection down until you sign in again. The same two problems can also strike during the initial connection attempt. The feature that behaves this way is Remote Control.